Priya, a freelance consultant on the Pro plan, is packing for tomorrow's customer meeting and still has no slides.

Claude's voice mode can take on the job while she talks; voice tasks are offered on Pro, Max, Ultra, and Team plans, but not on Free or Enterprise plans or in Claude for Apple Watch. She starts voice mode in a chat and says what she needs, for example, "I'm meeting a customer tomorrow. Find my notes from our last few calls and make me some slides." She carries on talking as Claude works, and Claude reports the results during the conversation. The finished work is then waiting to be opened in that same chat. Tasks count toward usage limits, so Priya may reach hers sooner than in a regular voice conversation.